**Our bucket lives in one Google Cloud project and our Claude calls come from another. Which one gets enrolled in EFS?**

Enroll the one that calls Claude. Enterprise Frontier Safeguards (EFS), which is in beta (Preview, in Google Cloud's terms), is turned on for the calling project, first with Anthropic and afterward with Google.

The Anthropic half happens in the Verification Portal at portal.anthropic.com. Look under **Programs** for **Enterprise Frontier Safeguards** and open it. The **Google Cloud projects** list is where you switch your calling project on. Should the project be absent from that list, raise it with your Anthropic account team. Google's enrollment of the project is the step that follows.